**Q: My understanding is that the Small Business plugin's payroll skill won't pay someone who shows up on a timesheet without a hire record. Is that true?**

Yes. In its roster check, the payroll-prep skill in Anthropic's Small Business plugin tells Claude to flag anyone new who has no hire record, with the instruction "Never pay a person who is not on the roster." The check also runs the other way. Someone who was paid last period but is absent now gets flagged too, because the gap means either a termination nobody recorded or a missing timesheet. Both flags come from comparing the active employee list with the last run.